**If I post a tool result to a Managed Agents session that's paused on its spend cap, won't the model read it and run up more charges? I've been holding results back for that reason.**

There is no need to hold them back. In Claude Managed Agents (beta), `user.tool_result` and `user.custom_tool_result` are settle events, meaning events that finish work already in progress, and a session at its budget accepts them. The platform records the result and does not trigger a new model request because of it.

Sending the result also doesn't unpause anything. The session stays paused at its budget after the result is recorded. The paused work resumes when you change or remove the budget through a session update.